A workspace's customer-managed encryption key can make a Claude Messages API request fail with status 400 even though the key may be in good health. That happens when network access controls on the key management service block the request to the key, and the code is `cmek_key_network_blocked`. A key that has been disabled or revoked is a separate case, solved by re-enabling the key and retrying, and the API reports it as `cmek_key_disabled`.